**Step 2 of the prompt eval workflow: the evaluation dataset**

An evaluation dataset is a collection of sample inputs that get merged into a prompt template for testing. Creating one is step 2 of the prompt evaluation workflow in Claude Academy's Claude with Amazon Bedrock course. When the template's only input is the user's question, the dataset is simply a set of different questions. The course's example uses three: "What's 2+2?", "How do I make oatmeal?" and "How far away is the Moon?".